**Q: Hi, first project with Claude here! It's on Google Cloud, the version Anthropic manages. Do the Fable and Haiku families work with that feature where one model asks a smarter one for help?**

Yes, both do. The feature is the advisor tool: a faster, lower-cost executor model does the task and consults a higher-intelligence advisor model for a plan or course correction. On Claude Models on Google Cloud (Anthropic managed), it is available in beta through the Messages API.

The supported Fable models are Claude Fable 5.2, Claude Fable 5.1 and Claude Fable 5. The supported Haiku models are Claude Haiku 5.5 and Claude Haiku 4.5. To use the tool, add type `advisor_20260301` to your request's `tools` and send the beta header `advisor-tool-2026-03-01`.